**Q: My Claude Code plugin has its `SKILL.md` right at the top level. Can the `skills` path just point at the plugin's own folder?**

Yes. Claude Code 2.1.221, released August 4, 2026, changed plugins to accept `"."` as a `skills` path, so you can point that path at the plugin root:

```json
"skills": "."
```

The same release updated the validation error for a root-level `SKILL.md` file, which began suggesting use of the plugin root. If you run into that error with your layout, the suggestion in the message and the `"."` path lead to the same fix. Acceptance of `"."` came with 2.1.221, so check `claude --version` if it is rejected.